A ferry operator set up Claude's connection to its sailing schedule twice: on Kubernetes under the name `ferry-tunnel`, and with containers on a server at the harbor office. The engineer retiring it hopes that one run of the commands covers both.

It doesn't. Removing an MCP tunnel in Claude Enterprise means stopping the tunnel stack and deleting its credentials on every install, each time with that install's own cluster context, name and directory.

The standard Helm commands use `values.yaml` and the name `mcp-tunnel`. An install with another install name puts its own name in place of `mcp-tunnel` in each step and command:

```bash
kubectl -n ferry-tunnel scale deployment/ferry-tunnel --replicas=0
```

For the Docker Compose install at the harbor office, the engineer runs the commands in that install's deployment directory.